# Finding out where Claude Code got its Bedrock region

When Claude Code uses Amazon Bedrock and the AWS region in effect is a surprise, there are two places it may have come from. Since the June 10, 2026 release, 2.1.172, an unset `AWS_REGION` led Claude Code to look in the config files under `~/.aws`, following AWS SDK precedence. To see which origin supplied the region, run this command inside Claude Code:

```
/status
```